A paralegal supporting a patent defense team is sorting document boxes. Some files show the patented product selling very well, others hold trade-magazine praise, and one describes competitors who tried and gave up. She asks whether any of this matters to a chart arguing that the invention was obvious.

It does. The `/claim-chart` skill, in the litigation-legal plugin of Anthropic's claude-for-legal repository, calls these secondary considerations and tells Claude to flag them when charting §103 obviousness in invalidity mode. Citing *Graham v. John Deere Co.*, 383 U.S. 1 (1966), Step 6 of the patent workflow lists five: commercial success, long-felt need, failure of others, industry praise and copying. Her sales files correspond to commercial success, the magazine articles to industry praise, and the abandoned competitor projects to failure of others. These flags sit alongside the primary reference, secondary references and documented motivation under *KSR* that the skill requires.